**Instructions lost after `/compact` in Claude Code**

`/compact` can leave a Claude Code session without an instruction that it had earlier, and there are two explanations. Either the instruction was given only in conversation, or it lives in a file that loads on demand and hasn't loaded again yet. For the first case, add the instruction to CLAUDE.md, the markdown file of persistent instructions, so that it persists.